**Holding Claude Code's security mod in place across launches**

An organization that wants Claude Code's security mod seated at each launch relies on managed settings on the machine, because those are what hold it there. The plan by itself does not: the choice of sign-in before a launch belongs to the person, and when the plan is the only reason for the seat, the next launch goes by whichever sign-in they used. The mod this describes is `sec-default`, the built-in plugin that shields organization policy from a person's installed plugins.